**Claude Fable 5.2 vs Claude Sonnet 5.6: where do the specs differ?**

They differ in price, default effort and knowledge cutoff. Claude Fable 5.2 costs $8 input / $40 output per million tokens, four times the $2 / $10 of Claude Sonnet 5.6.

Adaptive thinking, where the model decides how much to think, is always on for both. The effort parameter that steers it defaults on the Claude API to `high` for Claude Fable 5.2 and `medium` for Claude Sonnet 5.6.

The cheaper model has the later reliable knowledge cutoff: October 2026 for Claude Sonnet 5.6 against June 2026 for Claude Fable 5.2. Size limits are identical, with a 1M-token context window and 128K max output tokens on the synchronous Messages API.